# Questions about restricting tools in the Claude Agent SDK

**Which permission mode suits a tightly restricted agent?**
`dontAsk`, combined with an allow list. In TypeScript:

```typescript
const options = {
  allowedTools: ["Read", "Glob", "Grep"],
  permissionMode: "dontAsk" as const
};
```

The three tools are approved, apart from network-path reads and actions no mode auto-approves. Other calls that would prompt are denied, though an installed mod can approve some of them.

**Why did an unlisted read-only shell command run under that setup?**
Calls that need no approval in `default` mode run regardless of the list. Read-only Bash commands, file reads inside the working directories and tools like `Agent` that don't ask first all qualify. Adding a built-in tool's bare name to `disallowedTools` hides it entirely.

**Does `bypassPermissions` respect the allow list as a boundary?**
No. Claude Code approves most calls to unlisted tools in that mode, such as file edits and shell commands. Use `disallowedTools` (Python: `disallowed_tools`) to block particular tools.

**Can a deny rule cover many tools at once?**
Yes. In the deny list, `"*"` matches every tool and `"mcp__*"` matches every MCP tool on every server.

**Which calls does no allow rule approve?**

- `AskUserQuestion`
- MCP tools marked `_meta["anthropic/requiresUserInteraction"]` (Claude Code v2.1.199 or later)
- connector tools the organization set to `ask`
- custom tools marked `always_ask`
- `RemoteTrigger` calls that create, change or run a cloud scheduled task
- recognized `rm` and `rmdir` critical-path removals
- a file-reading tool's reads from a network path

These can reach the `canUseTool` approval callback even for an allowed tool. In `dontAsk` mode, most are denied without the callback being called.